Two conditions together create a configuration requirement for Claude Code: the organization has customer-managed encryption keys, and its Claude Code traffic goes through a gateway. Telemetry is on by default for gateway sessions that use the Anthropic API, and when both conditions hold, those sessions need the variable that switches it off. That variable is `DISABLE_TELEMETRY`, which the organization's managed settings can set for every developer the policy reaches:

```json
{ "env": { "DISABLE_TELEMETRY": "1" } }
```

Server-managed delivery alone can miss sessions, so MDM or a managed settings file should carry it too.